A data cube is the Allotrope Simple Model (ASM) pattern for multi-dimensional array data. Its `cube-structure` object declares `dimensions` and `measures`, giving each an `@componentDatatype` and a `concept`. Its `data` object then supplies the matching arrays of values. The instrument-data-to-allotrope skill in Anthropic's bio-research plugin illustrates it with absorbance over elapsed time:

```json
{
  "cube-structure": {
    "dimensions": [{"@componentDatatype": "double", "concept": "elapsed time"}],
    "measures": [{"@componentDatatype": "double", "concept": "absorbance"}]
  },
  "data": {
    "dimensions": [[0, 1, 2, 3, 4]],
    "measures": [[0.1, 0.2, 0.3, 0.4, 0.5]]
  }
}
```